A procurement analyst at a university is filling in a vendor comparison sheet. One column asks which kinds of security software an AI product can feed data into, and he needs the categories for Claude spelled out.

Anthropic's changelog entry on the Claude Compliance API, the interface that sends Claude data to outside security and compliance tools, gives the list. The over 100 tools that integrate with it fall into these areas: data loss prevention (DLP), SASE, data security, SIEM and security operations, identity, eDiscovery, AI security posture management, and AI observability and telemetry.

That is eight categories in all. He can copy them into the sheet and note that the integrations are available to IT and security teams on Claude Enterprise and the Claude Platform.